**How a more capable Claude model can be the cheaper choice**

Spending fewer tokens on a task reduces what the task costs, and stronger Claude models tend to need fewer tokens than weaker ones for the same work. Measurements establish the direction of this effect without fixing its size. As a result, a higher model tier with its effort setting turned down is frequently the least expensive configuration, and it can score better too. This is the "stronger model at lower effort" pattern.